**Q: Our per-request Inference hooks events suddenly went quiet, and the last thing I see is `inference_hooks_circuit_breaker_tripped`. What happened to our traffic?**

The circuit breaker for Inference hooks, the feature that has your organization's endpoint inspect requests and answer allow or deny, tripped automatically. The Claude Compliance API records `inference_hooks_circuit_breaker_tripped` in `GET /v1/compliance/activities` when calls to your Inference hooks endpoint cross a failure threshold and inspection is suspended to protect live traffic.

What happens to requests in that state depends on your organization's failure handling setting. With fail open, they are allowed through uninspected. With fail closed, they are rejected. The silence in the feed is expected, because no per-request Inference hooks activities are recorded while the breaker is tripped.